Async tools change the usual advice for Go developers on the Claude API. They require a hand-written loop, and that loop follows the dedicated async-tools pattern in place of the ordinary manual tool loop. The reason the recommended automatic option is ruled out is that async tools are unsupported by the Go SDK's beta tool runner, `BetaToolRunner`.